**Q: My Claude Agent SDK agent says `Not logged in` even though my key is sitting right there in `.env`. Shouldn't it pick that up by itself?**

It won't, because neither the Python nor the TypeScript Agent SDK loads `.env` files automatically. For an authentication error such as `Not logged in` or `Invalid API key`, confirm that `ANTHROPIC_API_KEY` is set in the same shell where you launch the agent.

On macOS or Linux:

```bash
export ANTHROPIC_API_KEY=your-api-key
```

In Windows PowerShell:

```powershell
$env:ANTHROPIC_API_KEY = "your-api-key"
```

To keep the key in `.env`, load that file yourself before calling the SDK, for example with the `dotenv` package.